**How to change a Slack workspace's Claude Tag settings with curl**

The Claude API has a beta endpoint, Update Slack Workspace, for changing the Claude Tag settings stored by a Slack workspace that your organization has connected. The call is `POST /v1/organizations/claude_tag/slack_workspaces/{id}`.

1. Put the workspace's identifier in a shell variable named `ID`. It fills the `id` path parameter and is a string that starts with `slws_`.
2. Decide which settings to change. They go inside one body parameter, `settings`, whose type is `BetaClaudeTagSettingsUpdate`.
3. Add the headers. Both `anthropic-version` and `anthropic-beta` are optional on this endpoint. The request below sends `2026-10-21` for the first and `experimental-claude-tag-2026-10-21` for the second.
4. Send the request with your API key as a bearer token.

```bash
curl https://api.anthropic.com/v1/organizations/claude_tag/slack_workspaces/$ID \
    -H 'Content-Type: application/json' \
    -H 'anthropic-version: 2026-10-21' \
    -H 'anthropic-beta: experimental-claude-tag-2026-10-21' \
    -H "Authorization: Bearer $ANTHROPIC_API_KEY" \
    -d '{
          "settings": {
            "enabled": true,
            "instructions": "Keep replies short."
          }
        }'
```

This request names two settings, `enabled` and `instructions`. It sets the first to `true` and the second to the text "Keep replies short." Because the endpoint performs a partial update, every other setting that the workspace stores keeps its current value. curl sends a POST here because of the `-d` option, so the command needs no explicit method flag.